**Q: Prereq checklist, please. Vendor side, before any customer applies for ZDR.**

A: A Claude Platform vendor whose end customers apply to Anthropic for zero data retention (ZDR) on Covered Models needs four things:

1. A Legacy ZDR arrangement on the organization that serves end customers. If it has none, ask your account team.
2. Anthropic's approval of your company for Enterprise Frontier Safeguards. If you aren't approved, apply. You don't have to set it up.
3. An organization that creates user profiles and enrollment links. It must be on the Claude API, set to **Customer use** in the Verification Portal, and without HIPAA readiness.
4. An admin who can accept the terms in the Verification Portal.